**Do prompts sent through the gateway reach Anthropic?**

To learn whether Anthropic sees model requests, prompts included, look at where they are routed. Requests that go to Microsoft Foundry, Claude Models on Google Cloud (Anthropic managed), Claude Platform on AWS or the Claude API are processed by Anthropic. In a Claude apps gateway deployment, that routing is set by the upstreams the operator configures: the Claude Code CLI sends to the gateway, and the gateway passes the request to an upstream. The answer therefore varies with each deployment's upstream list.